An authentication failure during a Helm install of Claude Platform MCP tunnels (research preview) can come from an `https://` prefix. Accepting the Console form's suggested audience, `https://api.anthropic.com`, leaves the federation rule out of step with the chart's default of `api.anthropic.com`, and the comparison is byte-for-byte. One remedy is changing the rule to the scheme-less value. The other is setting `api.wif.audience` in `values.yaml`:

```yaml
api:
  wif:
    audience: "https://api.anthropic.com"
```